"If we cannot figure out X in 2 days, we cut it" is a sample rule that puts a deadline on an investigation and drops the item when the time runs out. The two-day figure is an example of the practice known as time-boxing. It appears in write-spec, the spec-writing skill of Anthropic's product-management plugin, as one of the recommended measures against scope creep.